Settings tuned on a previous model deserve another pass once Messages API requests go to `claude-opus-5-6`. Compare results at more than one effort level, reconsider the limit you place on output tokens, and reread your prompts. Every migration to Claude Opus 5.6 includes these three tasks, whatever the starting model. For the prompt review, Anthropic's page "Prompting Claude Opus 5.6" covers what to change.